Where do a tool's arguments go when an eval transcript is recorded for the Claude API skill's hillclimb report? Schema v2 has no dedicated arguments field. The arguments are pretty-printed into the same string that holds markdown for system, user and assistant messages, and a tool's output is handled likewise. The tool's name can be supplied separately. On the `Turn` type these are `content` and the optional `name`, used with the roles `tool_call` and `tool_result`.